**Q: I spotted something called Brand24 in the Claude marketplace. What is it for?**

Brand24 is an app listed in the Claude marketplace with the tagline "Analyze online discussions". Its job is to bring social listening insights into Claude, meaning analysis of what people say online about a brand. The insights come from your own Brand24 data, and you reach them by having an ordinary conversation with Claude. The Brand24 listing sums up the idea as bringing your Brand24 insights directly into Claude, and it describes the access as instant.